When a rich-text editor fails to appear, a developer can tell Claude, "Troubleshoot my CKEditor integration — the editor isn't rendering". Toolbar work can begin with "Configure the CKEditor toolbar with image upload and markdown support". For a new setup there are "Add CKEditor 5 to my React app" and "Set up CKEditor with premium features in my Next.js project". These are the suggested prompts for the CKEditor plugin for Claude, which takes over guidance of the process once Claude is asked for help with any CKEditor task.